Somebody changed an encryption key registration on Tuesday, and the engineer who runs a board-game rules assistant wants to know when. He searches the same logs where the app's message requests show up and finds no trace of it.

He is looking in the wrong log type. Claude Models on Google Cloud (Anthropic managed) uses two Google Cloud audit log types, Data Access and Admin Activity. Most routes, `POST /v1/messages` among them, are Data Access. The encryption key routes are an exception, and Google Cloud records them in Admin Activity audit logs:

```
POST, GET          /v1/organizations/external_keys
GET, POST, DELETE  /v1/organizations/external_keys/{external_key_id}
```

The rule covers the whole group, including the `GET` routes. Switching the search to Admin Activity is the fix. These routes need the `externalKeys.*` permissions, which only `roles/claude.admin` includes among the three predefined roles.